`partial.content`, read inside a loop over `session.streamResponse(to:)`, holds the whole response generated up to that moment. With Claude for Foundation Models, the beta Swift package that serves Claude through Apple's `LanguageModelSession` on the OS 27 betas, streaming is incremental, and each element is a cumulative snapshot. It is not a delta containing only new text.

```swift
let stream = session.streamResponse(to: "Explain how tides work.")
for try await partial in stream {
  print(partial.content)
}
```